**By the time the read times out, the retry is already closed**

Ten seconds pass with no answer to a token refresh. In Anthropic's full refresh sample for Linked billing, a beta feature of Claude Platform OAuth, the chance to retry expired 6 seconds earlier, so the timed-out request can't be repeated. The short limit also helps a permitted retry land within the 30 seconds in which `auth.claude.com` accepts a replaced refresh token. Connecting is capped separately at 2 seconds. The Python constant for the retry limit, measured from the first request:

```python
SECOND_REQUEST_DEADLINE_SECONDS = 4
```